**If our rules were outdated for 0.20.0, wouldn't we see errors?**

*Our own policy engine decides access for self-hosted Claude Managed Agents instead of the built-in roles. I figured stale rules would fail loudly.*

Don't count on it, because access can widen silently. Release 0.20.0 renames some of the actions that your rules allow or deny and splits others into narrower ones. A rule denying an old name has no effect on the new name.

Rules that match actions by a pattern can also cover more than you meant. In 0.20.0, for example, allowing every `list` action lets people read each other's memories.

Update the authorization service before you upgrade the servers: add the new action names to your rules and grants, and review every pattern rule.